**Q: So the repository holding Skyline's AI context is open source too, not just Brendan MacLean's private notes?**

Correct. The repository is called pwiz-ai, and it is itself an open source artifact. MacLean, principal developer of the Skyline protein analysis software at the University of Washington's MacCoss Lab, moved all AI context into pwiz-ai and keeps it separate from the codebase so that it applies across all branches and time points. Anthropic's article on his use of Claude Code describes the repository as "context that belongs to the project, not any one contributor, and outlasts everyone who built it."